Claude Duet is a research preview of Claude, from Anthropic, that you message the way you would message a person. You type what you need or record a voice message, and it carries out the work in the apps you have connected. When something needs your attention, it lets you know. It is designed to ask before it sends a message, makes a payment, signs a document, or deletes anything. Access is by invitation, for Pro, Max, and Ultra plans in the US, India, Indonesia, Brazil, and Japan.